`gcloud iam roles undelete` restores a deleted custom role for a customer-owned Google Cloud Storage bucket under Enterprise Frontier Safeguards (EFS, in beta on Claude Platform). Run it within 7 days, because applying the setup file doesn't bring the role back. Changed grants or settings have a different fix: apply the setup again with the same values, and check that the plan destroys nothing.